**Grep seems fine to me. What does hooking up a language server really buy Claude Code in a large repo, and how do I set it up?**

It lets Claude search by symbol instead of by string. Anthropic's article "How Claude Code works in large codebases" explains that grepping a common function name in a large codebase returns thousands of matches, and Claude burns context opening files to work out which one matters. A language server protocol (LSP) server returns only the references that point to the same symbol, so the filtering is done before Claude reads anything. Setup requires two installs: a code intelligence plugin for your language and the corresponding language server binary. The Claude Code documentation covers the available plugins and troubleshooting.